**Evaluation plan: trying Claude's thinking on a puzzle-tutor feature**

A team is adding a logic-puzzle tutor to its product with the Claude API. Before launch it wants evidence about adaptive thinking, in which Claude reasons on the way to its answer. The plan has four checks, each based on a pattern from Anthropic's thinking examples.

1. **Look at the reasoning.** Claude's reasoning can be read through thinking blocks, so the team reads them for a sample puzzle. The reasoning can also be streamed, and the team tries that as well.

2. **Count what the reasoning uses.** Thinking is not free of tokens. A developer can count the tokens that the reasoning takes, and the team records that number for the sample puzzle. The cookbook recipe "Work with thinking blocks" covers reading, streaming and counting.

3. **Run the effort comparison.** Claude requests can be sent at different effort levels. Following the example "Comparing effort levels", the team picks a single prompt, leaves it unchanged, and sends it at every level. Each run gets two recorded figures: tokens and time. Since the prompt is the same throughout, the rows of the results table can be set side by side.

4. **Prototype the student's view.** With streaming thinking summaries, the interface displays a summary of Claude's thinking while it is coming in. The answer to the puzzle appears afterward. The team builds this screen and decides whether students find it helpful.

The written result is one table of tokens and time per effort level, a token count for the reasoning, and notes on the prototype.